**I'm building my first agent on the Claude API. It calls several tools in a row, and I assumed I'd need an extra switch so Claude can reason after each tool result. Is that right?**

No extra switch is needed if you use adaptive thinking, the mode in which Claude controls when and how much it thinks. Enable it in the request:

```json
{
  "thinking": {"type": "adaptive"}
}
```

Adaptive thinking automatically interleaves thinking between tool calls. Interleaving means that the reasoning can occur in the middle of the agent loop, between one tool call and the next. If your agent searches files and then edits one, thinking can happen between those two steps. The same setting leaves the depth to Claude on each request, so you have no token budget to adjust either. Confirm that your chosen model supports adaptive thinking.